# How to fetch one flagged message with curl on the Claude API

Get Review Item is a beta endpoint of the Claude API's Compliance API. It returns a message that Anthropic flagged for your organization to review, together with the request and response. These steps use the direct Anthropic API at `https://api.anthropic.com`.

**1. Get a credential that can read review items.** In a Claude Console organization, this is an OAuth token with the `flagged_messages:read` scope, and the token's user or service account must have the Admin role. A Compliance Access Key needs the `read:compliance_review_items` scope; a key of a parent organization, or of an organization under one, can use `read:compliance_user_data` or `read:org_audit` instead.

**2. Find the item ID.** For a message, this is its ID as the client received it or as a review case lists it, such as `msg_...`. Store it in `ITEM_ID`.

**3. Send the GET request.**

```bash
curl https://api.anthropic.com/v1/compliance/review/items/$ITEM_ID \
    -H 'anthropic-version: 2026-10-21' \
    -H "Authorization: Bearer $ANTHROPIC_API_KEY"
```

Two headers do the work. `anthropic-version: 2026-10-21` sets the API version, and the same value appears in the calls for Claude Platform on AWS and Google Cloud (Anthropic managed). The credential travels as a bearer token in `Authorization`. If the message was recorded with a user profile, also send that profile's ID (`uprof_...`) in the `anthropic-user-profile-id` header; leave the header out for a message recorded with none.

**4. Check the result.** A 200 response is a JSON object whose `type` is `compliance_review_item`. Beside `type` sit nine top-level fields: `actor`, `content_expires_at`, `created_at`, `details`, `item_id`, `organization_id`, `read_reason`, `user_profile_id` and `workspace_id`. Read the item and save any copy you need by `content_expires_at`, keeping in mind that it can stop being readable sooner.